**My window code sends messages to the Electron main process to trigger Zoom SDK calls. Both halves are my own code, so is checking those messages really expected?**

Yes, it is expected. Those messages are IPC, or inter-process communication, between the renderer process (which runs your window) and the main process. The Meeting SDK Electron setup guide in the partner-built Zoom plugin, in Anthropic's knowledge-work-plugins repository, includes this rule in its security baseline: "Validate all IPC boundaries between renderer and main process." The rule says all boundaries and lists no exception for code you wrote yourself. It bears on step two of the guide's minimal setup checklist, where you wire preload and main process APIs for invoking the Zoom Meeting SDK.